`EmptyResult` is a common type in the Model Context Protocol (MCP) schema, version 2026-07-28. It is a result that indicates success but carries no data. The schema defines it directly as `Result`, which is also the type of the `result` field in a successful `JSONRPCResultResponse`.

```typescript
type EmptyResult = Result;
```